**I'm curious about the thinking behind the Claude Code desktop redesign. Why did Anthropic bother rebuilding an app that already worked?**

Anthropic's explanation for the April 2026 redesign was that, for many developers, the shape of agentic work had changed. Instead of typing one prompt and waiting, a developer might start a refactor in one repo, a bug fix in a second and a test-writing pass in a third. The developer then checks each task as results come in, steers when something drifts, and reviews diffs before shipping. Anthropic said the new Claude Code desktop app was built for how agentic coding feels now: "many things in flight, and you in the orchestrator seat."